**Changing the spelling underline color in Claude Code**

Misspelled words in the Claude Code prompt input are underlined in your theme's error color unless you choose another one; an unrecognized choice also leaves you with that error color. You can give a name such as `yellow`, a hex value as `#rgb` or `#rrggbb`, `rgb(r,g,b)`, `ansi256(n)`, or `ansi:<name>`. The choice belongs in the `color` field, next to `enabled` in the `spellcheck` setting:

```json
{ "spellcheck": { "enabled": true, "color": "yellow" } }
```